# Bug write-up: three defects in a `new_tab` handler

**Component.** An executor, meaning the application code that runs calls from the Claude API's browser use tool (`browser_toolset_20260801`). It reports tabs in a `browser_state` content block.

**Defect 1: a confirmation string.** The handler put the text "Tab opened" next to the block. A successful `new_tab`, `switch_tab`, `close_tab` or `list_tabs` result holds exactly one `browser_state` block and no text or image, because the API writes what Claude receives.

**Defect 2: an empty `state_changes`.** A shared helper always emitted `"state_changes": []`. An empty array is rejected; when there is nothing to report, the field is left out. For `new_tab` there is always something to report: exactly one `tab_opened` entry whose `tab_id` matches the tab marked `active: true`.

**Defect 3: the wrong URL.** The handler waited for redirects before reading the address. The API takes the active entry and fills in `Created new tab with tab_id: {tab_id}, URL: {url}. It is now the current tab.`, so that entry should hold the URL the tab was opened at. Later results carry the tab's then-current URL.

**Corrected result.**

```json
{
  "type": "tool_result",
  "tool_use_id": "toolu_01WvHSbQVV9j5nWGvTmk4vNL",
  "toolset_name": "browser",
  "content": [
    {
      "type": "browser_state",
      "tabs": [
        { "tab_id": "tab-1", "title": "Documentation", "url": "https://example.com/docs" },
        { "tab_id": "tab-3", "title": "", "url": "about:blank", "active": true }
      ],
      "state_changes": [{ "type": "tab_opened", "tab_id": "tab-3" }]
    }
  ]
}
```

Claude now reads `Created new tab with tab_id: tab-3, URL: about:blank. It is now the current tab.`

**Failure path.** If the tab cannot be opened, the handler returns ordinary error text with `is_error: true` and drops the block. A `browser_state` block never accompanies an error, appears at most once per `tool_result`, and belongs only on results that answer a browser member call.